Support staff at a language-learning app keep asking the developer to look up, put away or remove tutoring runs by hand. A small command-line helper would free up that time, provided the platform offers calls for runs that already exist.

It does. In Claude Managed Agents each run is a session, and the Python SDK groups session management under the beta namespace `client.beta.sessions`. Three methods act on one session and take its `session_id`: `retrieve` fetches the details, `archive` archives it, and `delete` deletes it. The fourth, `list()`, works with no arguments at all.

```python
import anthropic

client = anthropic.Anthropic()

sessions = client.beta.sessions.list()
session = client.beta.sessions.retrieve(session_id="sesn_011CZxAbc123Def456")
client.beta.sessions.archive(session_id="sesn_011CZxAbc123Def456")
client.beta.sessions.delete(session_id="sesn_011CZxAbc123Def456")
```

The helper can map one subcommand to each method, reading an ID such as `sesn_011CZxAbc123Def456` from the command line for all of them except the listing.